With a Google Cloud Storage bucket, `storage_verification_failed` on the Admin API's activate request means a check failed while activating External Storage (customer-owned storage under the Enterprise Frontier Safeguards beta). Carry out what each `message` in `error.details.failed_checks` asks. If you apply the setup again, let 10 minutes pass before you send the request once more. A `message` may tell you to create new External Storage; in that case, activate the new one rather than the original.